A customer deploying an Enterprise Frontier Safeguards (EFS) storage stack for a bucket that another company registers does not verify the setup itself. It first shares its bucket name, AWS region and AWS account ID with that company, then deploys the CloudFormation stack, then reports that the deploy is done. The final step belongs to the company, which presses "Test setup".